A catering company's owner is heading into a slow season and wants to look two months ahead, not one, while planning around a specific pay date. The plan-payroll skill in Anthropic's Small Business plugin accepts two arguments for this.

The first is `--horizon`, the forecast window in days. It takes 30, 60 or 90 and defaults to `30`. The second is `--payroll-date`, an optional argument giving the date payroll runs. When it is left out, the skill uses the next scheduled pay date.

For a two-month view, the caterer sets the horizon like this:

```
--horizon 60
```

She adds `--payroll-date` only if the run she cares about is not the next scheduled one. Both values go into the chain's first step, where the cash-flow-snapshot skill forecasts whether payroll is covered.